**Q: Zoom chatbot setup order?**

The Zoom Chatbot API sends messages under your bot's identity. For it, the `build-zoom-team-chat-app` skill in the partner-built Zoom plugin (Anthropic's knowledge-work-plugins repository) lays out an eight-step getting-started checklist:

1. Read the API Selection Guide.
2. Complete Environment Setup.
3. Obtain the credentials: Client ID, Client Secret, Bot JID, Secret Token and Account ID.
4. Enable Team Chat in Features.
5. Configure the Bot Endpoint URL and Slash Command.
6. Set up ngrok for local testing.
7. Implement a webhook handler.
8. Send a first chatbot message.

The skill lists ngrok as its tool for local webhook testing, and the checklist puts that setup just before the webhook handler.